Project instructions in the new Claude Projects are set once for the whole project. Claude splits the related work that a user sends into threads that run in parallel, and every one of those threads starts with the project's instructions. Anthropic described this behavior in its November 30, 2026 changelog entry announcing the Projects beta for Team and Enterprise plans.